No API call is needed to enable Enterprise Frontier Safeguards (EFS) on an existing, eligible Claude Platform workspace. In the Claude Console you pick EFS, set your bucket in each of the two storage settings, add your key when you have one, and then save. If the workspace carries traffic, get its customers' user profiles approved beforehand. All of these selections are on the workspace's **Data retention** page.